An elevator-maintenance assistant on `claude-opus-5-6` keeps a thick service manual at the start of every request and relies on prompt caching to reuse it. After long remote diagnostics, the developer sees that the next request no longer reads the manual from the cache.

The cause is the pause. With async tools on the Claude Messages API, the diagnostic call gets a `status: "running"` result, Claude calls `wait`, and the application holds that call by leaving it unanswered. No request is open in that time. A wait that outlasts the prompt cache's lifetime loses the cache.

The application decides how long a hold lasts, so the developer can weigh its length against that lifetime. The optional `max_wait_seconds` on the `wait_20261101` tool, an integer from `1` to `86400`, caps one wait, and the application enforces it. The entry belongs in `tools` from the first request, since adding it later also invalidates the prompt cache.